**Worked example: three custom tool calls under auto mode in Claude Managed Agents**

Suppose an app uses Claude Managed Agents on Claude Platform on AWS and has given one of its custom tools the `auto` permission policy. Auto mode for custom tools is in beta there, as it is on the Claude API and on Claude Models on Google Cloud (Anthropic managed). The work is divided between two parties: the server judges each call, and the app runs the tool.

During a session the agent calls the tool three times. For each call the app receives an `agent.custom_tool_use` event and checks its `evaluated_permission` before doing anything else.

| Call | Server's judgment | `evaluated_permission` | What the app does |
|---|---|---|---|
| First | Judged safe | `allow` | Runs the call |
| Second | Can't tell | `ask` | Asks for approval |
| Third | Judged high-risk | `deny` | Skips the call |

The first call proceeds because the server allowed it. For the second, the server could not decide whether the call was safe or high-risk, so it hands the question back and the app seeks approval. The third was denied as high-risk, and the app leaves it unexecuted.

One tool produced three different outcomes here because auto mode evaluates every tool call separately. An app that read `evaluated_permission` only on the first event would have missed both the `ask` and the `deny`, so the check belongs on each `agent.custom_tool_use` event.